**New to the claude-cookbooks repo. Does the sample Acme Insurance manual actually get into payouts and denials?**

Yes, it covers both. In `cost_optimization/assets/policy_manual.md`, Section 3 (Payout Calculation Rules) includes total loss thresholds, replacement cost versus actual cash value (replacement cost minus depreciation), supplements for damage found after teardown, subrogation (recovering money from the other party's carrier), salvage and towing, and diminished value. Section 4 follows with a table of twelve exclusion and denial codes, EXCL-01 through EXCL-12. Each row names the exclusion, gives a policy form reference and adds notes. EXCL-02, for example, is racing or speed contests, cites PP-00-01 §A.12, and notes that track-day events are excluded even if "non-competitive." Acme Insurance is a made-up company, and its codes are sample data.